**Now that Notion has Claude agents doing work inside it, where does Notion think its interface is heading?**

Toward people checking what agents produce. In a Q&A about External Agents, the Notion feature built on Claude Managed Agents, Anthropic asked product manager Eric Liu how Notion would change over the next six months. Liu answered that the interface "is becoming more about human beings reviewing the work of agents." He then described Notion's role in one line: "We are the translation layer to agents." His answer was an outlook on the product's direction at the time of that interview.